High-quality business recommendations for every merchant partner, regardless of size, at any hour, and across a region's varied markets and languages: this was the goal behind bringing enterprise-level account management to all sellers on Grab. According to Anthropic's case study on Grab's use of Claude, traditional support models fell short of it, because they could not serve such a diverse merchant base efficiently and still keep advice personal to each business.